In one test run at default effort, Claude spent 90–163 thinking tokens on a pricing problem that had two options, but only 0–6 on a question about a capital city. The gap comes from Claude judging how complex each input is and whether reasoning would improve its reply. Multistep problems get a long thinking block, and factual questions can get none whatsoever. On Claude Platform, this per-request judgment about reasoning is known as adaptive thinking.